Relabeled sessions stay under their old cost code in a ferry operator's budget app. The app refreshes only those Claude Enterprise cloud sessions that its activity poll reports.

Polling the Compliance API remote session list with `order_by=updated_at` can miss a tag change. To follow changes to session tags, which eligible Claude Enterprise organizations can use, read the `ccr_session_tags_updated` activity in the Compliance API Activity Feed.

The activity signals a change without giving the new label. It lists the IDs of the tag keys that changed, never a key's text or a value, so the app then reads current tags at `session.tags` from `GET /v1/compliance/apps/sessions/remote/{session_id}/messages`. Moving a session into or out of a project doesn't record the activity. When a chat continues in a session, a tag change there records `claude_chat_tags_updated` instead.